The lead at a comic book price guide asks for the agent's tools to run in asynchronous mode during the recurring valuation job, not only in sessions that someone starts by hand.

Claude Managed Agents (beta) has a setting for that on the scheduled deployment, the resource that starts sessions on a cron schedule. Set `async_tools` (`asyncTools` in Java and PHP, `AsyncTools` in C# and Go) to `{"type": "enabled"}` when creating or updating it. In Python:

```python
client.beta.deployments.update(
    deployment.id,
    async_tools={"type": "enabled"},
)
```

Async tools can add runtime and token costs to each run. The API checks the agent's models when async tools are turned on, and again when the agent is changed while they are on. If a model doesn't support them, the request gets a 400 error. Sessions copy the value at start, so the setting applies from the next run.